A platform engineer at a logistics firm is scripting the setup of his company's Claude API organization. One step should add a new entry for an outside key, and he wants to know which call does that and whom the entry will belong to. In the Claude API, the operation is Create External Key, one of the External Keys endpoints:

```
POST /v1/organizations/external_keys
```

This request creates an external key config, and the config is owned by the caller's organization. The path carries no key ID, unlike the get, update, delete and validate endpoints. His script has to use the **POST** method here, because a **GET** on the same path is List External Keys, which reads the organization's configs instead of creating one.